**One product, two very different clocks**

A sports news site uses Claude in two places. During matches, an editor waits on live recap paragraphs. At the end of the season, the site regenerates thousands of player summaries that nobody needs right away. Both jobs currently run the same way at the same price.

Claude Platform has an option at each end of the speed and price trade-off. For the season summaries, batch processing fits: it handles many Messages API requests asynchronously in one batch, at half the standard price. Asynchronous means the site submits the work without waiting on each reply.

For the live recaps, fast mode delivers up to 2.5 times more output tokens per second. Two conditions apply: it works on supported models only, and it carries premium pricing. The site can pay less for the patient job and more for the urgent one.